**`depends_on` in the MCP tunnel Compose file**

`depends_on` ties the `tunnel-client` service to the `mcp-proxy` service in the reference Compose file for a Claude Enterprise MCP tunnel. The entry belongs to the client's definition and names the proxy as its dependency:

```yaml
    depends_on:
      mcp-proxy: {condition: service_started, restart: true}
```

With this declaration, Docker Compose stops the tunnel client before it stops the proxy, and it restarts the client along with the proxy.